**Q: After February 2027, which Claude Desktop sessions on an LLM gateway ask the provider for a review, and what do they send? Only Auto mode ones?**

More than those. Claude Code's built-in safety check ends on February 16, 2027. After that, while Auto mode is allowed (`autoModeEnabled` isn't `false`), Claude Desktop 19.9903.1 or later asks the model provider for the review even where **Server-side Auto mode checks** is off. The requests come from:

* Sessions in Auto mode
* Code sessions in **Plan** mode
* Sessions in other permission modes, such as **Manual**, when Claude can act in a browser or the preview pane

Every one of these requests carries session details, such as folder paths and a user name, in the `safeguards` field. Both your gateway and your provider receive them.